**Or sign in with Claude.ai: leaving 3P mode**

**Or sign in with Claude.ai**, on the sign-in screen of Claude Desktop on third-party (3P), takes the user back to standard Claude Desktop without removing any data. In organizations that use the Enterprise Admin Console, the control to click is **Return to Claude.ai sign-in** instead. To remove the locally authored 3P configuration as well, delete the `configLibrary/` directory.